**`client.beta.organization`: the Admin API in the SDKs**

`client.beta.organization` is the namespace under which the Python, TypeScript, C#, Go, Java, PHP, and Ruby SDKs expose the Admin API. SDK support arrived on August 26, 2026, together with support in the `ant` CLI.

```
client.beta.organization
```

The CLI and SDKs cover organization info, members, invites, workspaces and workspace members, API keys, rate limits, service accounts, workload identity federation issuers and rules, and customer-managed encryption keys.